An MCP client that acts through a chain of agents or tools raises authorization questions: how tokens are exchanged on behalf of someone, how downstream resources are accessed, how a token's audience is restricted, and how consent works. Because multi-agent chains are also central to agentic use cases, these questions are shared heavily with the Agents Interest Group. The Model Context Protocol's Authorization Interest Group handles them as delegated and agentic access.